"We've been able to focus more on productizing the experience versus training our own models or even fine-tuning them, because there's already so much we can do," said Jon Noronha of his presentation company. In his view, the quality of models like Claude spared the business from assembling a huge AI team. Anthropic's customer story adds that the sharp pressure to hire AI specialists aggressively had lifted, even though the company, Gamma, regards itself as AI-native.